**Our OAuth token endpoint wants a client ID and a scope, but our self-hosted Claude Managed Agents server doesn't seem to send them. How do I add those, and what if the endpoint needs something stranger?**

That is the default behavior. With the `oauth_exchange` credential supplier, used for short-lived model gateway tokens, the server sends the token endpoint just two things: `grant_type` and the assertion, the signed statement that your HTTP callback returned. To send more, add `client_id`, `scope`, `params`, or `auth` to the `exchange` block under `inference.credentials`.

When those four fields can't satisfy the endpoint, drop `exchange` entirely. Your callback then obtains the access token on its own and returns it in the `assertion` field of its reply. The server forwards that value to the gateway.